**Q: Our Owner says 1Password for Claude is turned on for our Enterprise org. So it's ready to go on my laptop now, with nothing for me to do?**

Not yet. When an Owner enables 1Password for Claude for a Team or Enterprise organization, eligible users start seeing the options for connecting it: the Claude Desktop banner, the in-chat prompt and the entry under **Settings > Connectors**. Enabling it doesn't install anything.

Each person still installs and sets up the required apps and extensions. On your Mac, that means Claude Desktop, Claude in Chrome, the 1Password desktop app and the 1Password browser extension, along with a 1Password account. After that you can connect through any of those options. The integration is in beta.